**The Plugins page says `CRYPT_E_NO_REVOCATION_CHECK (0x80092012)`. I have no idea what that means. Help?**

This Windows error, shown when Claude Desktop on 3P loads a git plugin marketplace, means git was unable to check whether a certificate has been revoked. One possible cause is a TLS-inspecting proxy that issued the server's certificate without a certificate revocation list (CRL) address.

One fix is on the proxy: have it issue certificates that include a CRL address your devices can reach. The alternative is on each device, where you set `sslBackend` to `schannel` and `schannelCheckRevoke` to `best-effort` for that server in git's system-level configuration. After either fix, click **Retry** in the banner on the **Plugins** page.